Budget planning for a solar-installation quoting assistant includes a line that assumes last quarter's Amazon S3 bucket disappears soon. The assistant runs on Claude Platform on AWS, and the bucket was its customer-owned storage for Enterprise Frontier Safeguards (EFS), which is in beta.

That assumption doesn't hold. On Claude Platform on AWS, a storage destination can't be deleted once a workspace has used it. The bucket therefore keeps showing as **Draining**, the status for a bucket that a workspace used before and none uses now.

The plan should keep both the bucket and Anthropic's access to it. While the status is **Draining**, that covers versioning, lifecycle rules, the KMS key and the IAM roles too. Before removing Anthropic's access, the team should talk to its Anthropic account team.